An example to match and an uncertainty flag are two ways to improve a variance draft from Claude Cowork. For the first, drop last quarter's commentary into the working folder, and Cowork matches its structure and voice. For the second, add this to the prompt: "flag any line where the driver isn't clear from the data". The flags show exactly where to dig before the review.